With a board call starting in ten minutes, a general counsel at a software firm is partway through preparing a stop-infringing letter when more questions come up. She knows her bargaining position but has not yet considered insurance.

Anthropic's claude-for-legal litigation-legal plugin allows for this. When a demand triggers the strategic block of the `/demand-intake` skill, the extra questions on leverage, the other side's best alternative, tone and privilege filters, Claude is told to offer three choices:

- **Answer now:** walk the whole block, which takes 5-7 minutes.
- **Answer partial:** walk only the subset the user feels prepared for.
- **Skip:** proceed to the draft with only the core block.

Claude is also to state the cost plainly: the strategic block "is where most of the pre-writing value lives," and "Skipping it produces a thinner draft." Answer partial fits her, since she can cover leverage and leave insurance out.